**Matching three outcomes to three browser calls**

After clicking a field, typing into it and pressing Enter, your application has three outcomes to report to Claude's browser use tool (`browser_toolset_20260801`). All three travel in a single new `user` message as three separate blocks. Two values are copied from the originating `tool_use` block onto each one: its `id`, which goes in `tool_use_id`, and its `toolset_name`, which is `"browser"`. In Python, each `tool_result` begins this way:

```python
result = {
    "type": "tool_result",
    "tool_use_id": block.id,
    "toolset_name": "browser",
}
```